**Forty turns into an agent session, Claude rejects a thinking block. I don't even know which part of my request got edited. How do I narrow it down?**

Search only what comes before the first block that the Claude API names, because the prefix check fails a thinking block when earlier content has changed. Then read the whole 400 message. Where the API can tell, it says what changed: `system`, `tools`, the first message or block that differs, content that is missing or new, or an earlier thinking block that is missing or out of order. Treat that sentence as a hint for humans, since its wording can change. When there's no error, or it names no change, begin from other evidence, such as a `prefix_binding_mismatch` entry in `input_transformations` or more output tokens.